**I assumed hookify rule files belong inside the plugin's own folder, next to its other files. Is that where they go?**

They do not. The hookify plugin's `/hookify` command file says rule files must be created in the project's `.claude/` directory and not in the plugin's `.claude/` directory. The project location is the current working directory, meaning the directory where Claude Code was started. Each rule file follows the path `.claude/hookify.{name}.local.md`, relative to that directory. If the project has no `.claude/` directory yet, it is created first:

```bash
mkdir -p .claude
```

Location is also the first troubleshooting check the command file lists when a rule doesn't trigger after creation.